**Stopping Claude from skipping approvals in scheduled tasks and the built-in browser**

Scheduled tasks and the built-in browser are the specific places in Claude's unified chat and Cowork experience where one Enterprise control on approvals takes effect. Disabling it takes away users' option to have Claude use tools, edit files, or browse websites without requesting approval. Admins find this control in Organization settings under the name Allow "Skip all approvals" mode.